**Q: I vaguely recall that a headless Zoom bot in Docker has a small config file for audio, somewhere under `~/.config`. Is that so, and what goes in it?**

You recall correctly. The Dockerfile in the Zoom plugin's Linux transcription bot guide (anthropics/knowledge-work-plugins) creates `~/.config/zoomus.conf` as part of setting up PulseAudio for headless audio. The file has one section, `[General]`, with one setting, `system.audio.type=default`. It is written at image build time:

```dockerfile
RUN mkdir -p ~/.config && \
    echo "[General]\nsystem.audio.type=default" > ~/.config/zoomus.conf
```

The same guide gives creating this file as the solution when, in Docker, the audio subscription succeeds but no audio callbacks arrive.